The technical lead at a design studio hears that Claude's Slack settings can now be controlled from code. His studio has a Claude Console organization, and he asks whether he can start building against the feature with it.

As of Anthropic's announcement on October 23, 2026, he could not. The Claude Tag API, a set of endpoints for reading and changing Claude Tag settings on Slack channels and workspaces, was released in beta for Claude Enterprise. Anthropic stated that it "isn't currently available to Claude Console organizations."

The account type is therefore the first thing to check before writing any code. In a Claude Enterprise organization, the Primary Owner creates an Admin API key in claude.ai with the `read:claude_tag` or `write:claude_tag` scope, and that key is used with the `/v1/organizations/claude_tag/` endpoints.